A moving company's estimator agent, built on Claude Managed Agents, sometimes needs a person to approve an action or needs the company's own truck-availability tool to answer. The backend holds a streaming connection open for hours just to catch those moments.

A webhook can take the place of the open stream. `session.status_idled` fires when the agent is awaiting input: a tool approval, a custom tool result, or the next message. Subscribe an HTTPS endpoint to it in the Console under Manage → Webhooks. On delivery, verify it with the Python SDK's `client.beta.webhooks.unwrap()` and load the session with `client.beta.sessions.retrieve(data.session_id)`, where `data` is the returned event's `data`.

Two cautions apply. The event also fires for a session paused at its budget, so check `stop_reason` on the latest `session.status_idle` event in the session's event list. With async tools, the webhook might not fire for a call that waits on you.